On the afternoon before publishing his first Claude Code plugin, Kwame suspects he has forgotten something in the written material but has no way to tell what.

The command-development skill in the plugin-dev plugin provides a documentation checklist to go through before releasing a slash command:

```markdown
- [ ] Description in frontmatter is clear
- [ ] argument-hint documents all arguments
- [ ] Usage examples in comments
- [ ] Common use cases shown
- [ ] Error messages are helpful
- [ ] Requirements documented
- [ ] Related commands listed
- [ ] Changelog maintained
- [ ] Version number updated
- [ ] README created/updated
- [ ] Examples actually work
- [ ] Troubleshooting section complete
```

Frontmatter is the YAML block at the top of the command's Markdown file, and `argument-hint` is one of its fields, written for example as `argument-hint: [arg1] [arg2] [optional-arg]`. Kwame works through all twelve items. He finds an argument missing from his hint and a version number left over from the beta, and fixes both before release.